A user types "good morning" and waits longer than such a message seems to deserve. With Claude Fable 5.2 running at `high` or a level above it, thinking precedes almost every response, which can add delay and cost to basic requests. An instruction to reply without deliberation didn't prevent that thinking at `medium` and above when Anthropic tested it. What helps is giving those turns a lower effort level, effort being the setting for how much the model thinks.